An empty Activity Feed on the afternoon you switch on logging of Anthropic staff access proves little. Recording may need up to 2 hours to begin, and an individual event may land as late as 2 business days after the access happened. The feature behind these events is Access Transparency, delivered through the Compliance API. It logs only the access that it covers. On Claude Platform, data in customer-owned storage, which is your own cloud bucket under Enterprise Frontier Safeguards (EFS, in beta), produces no record there.